**How can I confirm in code that what I put on a slide is a real table?**

Use the python-pptx check from the PowerPoint XML Reference of the Pitch Agent's pitch-deck skill (anthropics/financial-services). That reference marks the step as critical: after creating any table, you must verify that it is an actual table object and not text with separators.

```python
for shape in slide.shapes:
    if shape.has_table:
        print(f"✓ Found table: {len(shape.table.rows)} rows, {len(shape.table.columns)} columns")
```

The loop walks every shape in `slide.shapes` and tests `shape.has_table`. For each table it finds, it prints the row count from `len(shape.table.rows)` and the column count from `len(shape.table.columns)`.